**Module-level variables as state in a Claude Code mod**

A module-level variable is the shortest-lived place for a Claude Code mod, a plugin that can draw in the interface, to keep a value. It lasts until the module reloads, such as when you edit the module during development. Use one for a value you can afford to lose, like which tab of a pane is active:

```javascript
let tab = 'one'
```

Values that must outlive a reload belong in `$.state`, which lasts for the session, or in `$.store`, which carries over between sessions.